# Runbook: freezing writes to skills, agents and sessions on Claude Platform on AWS

Use this procedure when a role must stop changing skills, agents and sessions during a release window. Claude Platform on AWS checks each API route against an AWS IAM action; prefix every name below with `aws-external-anthropic:`.

1. **Freeze skills.** Deny `CreateSkill`, `UpdateSkill` and `DeleteSkill`. `UpdateSkill` is essential, because both `POST /v1/skills/{id}/versions` and `DELETE /v1/skills/{id}/versions/{version}` map to it. A `Create*` deny alone permits new versions, and a `Delete*` deny alone permits version deletion.

2. **Freeze agents.** Deny `CreateAgent` (`POST /v1/agents`), `UpdateAgent` (`POST /v1/agents/{id}`) and `ArchiveAgent` (`POST /v1/agents/{id}/archive`). An agent can be archived but never hard deleted, so `Delete*` does not catch `ArchiveAgent`. The read actions can remain: `GetAgent` serves `GET /v1/agents/{id}` and `GET /v1/agents/{id}/versions`, and `ListAgents` serves `GET /v1/agents`.

3. **Freeze sessions.** Deny `CreateSession`, `UpdateSession`, `ArchiveSession` and `DeleteSession`. Without the `UpdateSession` deny, the role keeps `POST /v1/sessions/{id}` and every write to an existing session's events, resources or threads. Sending events, adding or deleting resources and archiving threads all survive denies on `Create*`, `Delete*` and `Archive*`.

4. **Check for `ProcessEnvironmentWork`.** This action is meant for workers that process self-hosted environment work items. Step 3 closes every write route under `/v1/sessions`, yet a principal holding `ProcessEnvironmentWork` remains able to stop a session that runs in a self-hosted environment.

The complete deny list has ten actions:

```text
CreateSkill    UpdateSkill    DeleteSkill
CreateAgent    UpdateAgent    ArchiveAgent
CreateSession  UpdateSession  ArchiveSession  DeleteSession
```